**I signed in with `--scope org:admin` figuring admin includes everything. Why can't Terraform manage my agents now?**

That flag swaps out your login's default scopes instead of adding to them. On the Claude API, the Anthropic Terraform provider needs a login with the default scopes for Claude Managed Agents resources such as `anthropic_beta_agent`, and your admin-scoped login no longer has them. Use a default-scope login for the agents, and keep `--scope org:admin` for organization resources such as workspaces and service accounts.

Federation profiles are equally strict. For Managed Agents resources, the profile's federation rule must carry `workspace:developer`, and no other scope works, so a rule with only `org:admin` is no substitute.